Years of notes, documents and files collected in Evernote can become material for an AI tool once the account is connected to that tool. With the connection in place, the tool can look through that captured material, edit and organize it, and place new work directly into notebooks. The Claude marketplace listing for the Evernote plugin attributes these abilities to the Evernote MCP server, which is what links the account to the user's AI tools.